The Primary Owner role in a Claude organization cannot be assigned through SCIM group mappings, the feature that sets roles from Identity Provider group membership. It can only be transferred manually, from Organization settings > Members. For that reason the intended Primary Owner should be set before SCIM is enabled. SCIM directory sync is available to Claude organizations on Enterprise plans and is not available on Team plans.